Recruiter Farah fetches people from HubSpot to build a call list, but the response has names and email addresses with no phone numbers, although she can see the numbers in the CRM.

She left out the `properties=` parameter. Without it, the HubSpot CRM API returns only default properties. The hubspot-api reference in Anthropic's claude-tag-plugins repository lists them. Contacts return `hs_object_id`, `createdate`, `lastmodifieddate`, `email`, `firstname` and `lastname`. Companies return `hs_object_id`, `createdate`, `hs_lastmodifieddate`, `name` and `domain`. The modification field differs between the two: `lastmodifieddate` on contacts, `hs_lastmodifieddate` on companies.

The reference treats these defaults as a starting point and advises always passing `properties=` explicitly in real usage. Farah names what she needs:

```
GET /crm/v3/objects/contacts?properties=firstname,lastname,phone,jobtitle
```